**What changes when an agent cannot see the user's disk**

Moving an agent into a container or onto a remote server cuts it off from the files on the user's machine. A developer adding Agent Skills support to that kind of agent does not have to redesign the whole lifecycle: parsing `SKILL.md` files, disclosing skills to the model and activating them all carry over unchanged once the skills are present. The part that must be handled differently, with an approach for each skill scope, is discovery.